A pitch deck built on an existing PowerPoint template takes four things from that template: its brand colors, its font family, its spacing conventions and its section structure. No specific colors are prescribed in place of the brand ones. This deference to the template is written into `formatting-standards.md` under the heading "Template Adaptation", in the pitch-deck skill of the Pitch Agent plugin from Anthropic's anthropics/financial-services repository.